Editing SharePoint lists, publishing SharePoint pages and creating sharing links are not available to Claude until an administrator turns them on. Members need Claude Desktop 19.9903.0 or later, and any tool that changes content needs a write permission too, such as `Sites.ReadWrite.All` for editing list items or `Files.ReadWrite.All` for sharing links and page publishing. The switches, **SharePoint lists and page publishing** and **Sharing links**, start off and sit under **Optional tools** on the **Microsoft 365** connector card of the Claude for Government Config page.